Claude Code 2.1.336 marks a change in what happens after a sign-in to an Enterprise Admin Console organization ends. Versions before 2.1.336 refuse at most one start, and can then start without the organization's connection, which is the provider or gateway on the console's **Connection** page. In version 2.1.336 itself, the refusal message has its own wording and begins `Claude Code did not start because your sign-in to your organization has ended`.